Migrating to a replacement bucket and quitting customer-owned storage altogether leave you with the same duty in the Enterprise Frontier Safeguards (EFS) beta: the previous Amazon S3 bucket stays, and Anthropic keeps its access. The duty has two end conditions, and both must hold. All of the bucket's contents must have aged beyond the retention period, though you should expect some objects to remain afterward. The bucket must also have dropped off the Claude Console list named **Storage destinations**.